`ANTHROPIC_WORKSPACE_ID` holds a `wrkspc_...` value and is required when the federation rule covers multiple workspaces. It is one of four ID variables that a GitHub Actions job sets in `env` to reach the Claude API through Workload Identity Federation (WIF), next to `ANTHROPIC_IDENTITY_TOKEN_FILE`, the path of GitHub's token. The other three name the federation rule (`fdrl_...`), the Anthropic organization (a UUID) and the service account (`svac_...`):

```yaml
env:
  ANTHROPIC_FEDERATION_RULE_ID: fdrl_...
  ANTHROPIC_ORGANIZATION_ID: 00000000-0000-0000-0000-000000000000
  ANTHROPIC_SERVICE_ACCOUNT_ID: svac_...
  ANTHROPIC_WORKSPACE_ID: wrkspc_...
  ANTHROPIC_IDENTITY_TOKEN_FILE: /tmp/gha-jwt
```